**Limits of `--load-subscribe` in the MCP Inspector**

`--load-subscribe`, the MCP Inspector's notification fan-out test, tolerates partial setup failure: a session that cannot open or cannot subscribe is added to `failed`, and the remaining sessions carry on. Using more than one subscriber requires a server reached over HTTP or SSE, and the additional sessions authenticate with stored credentials only. The flag cannot be used together with `--load-connections`, `--load-churn`, stepped load (a run in stages by concurrency or rate), `--load-warmup` or `--load-open-loop`.